A graduate student named Olu is writing a small client library for her lab. It has to start runs of work, show them in a table, change one, and tidy up the old ones, and she is mapping each function to a request.

Anthropic's beta API reference lists six endpoints for managing sessions:

```http
POST   /anthropic/v1/sessions
GET    /anthropic/v1/sessions
GET    /anthropic/v1/sessions/{session_id}
POST   /anthropic/v1/sessions/{session_id}
DELETE /anthropic/v1/sessions/{session_id}
POST   /anthropic/v1/sessions/{session_id}/archive
```

They are Create Session, List Sessions, Get Session, Update Session, Delete Session and Archive Session, in that order. Get, Update and Delete share the path `/anthropic/v1/sessions/{session_id}` and differ only in the method: `GET`, `POST` and `DELETE`. For tidying up, Olu has two separate endpoints to wrap, since deleting uses `DELETE` on the session's path and archiving uses `POST` on its `/archive` path.